The quality checklist in the mcp-builder skill's Node/TypeScript MCP Server Implementation Guide (SDK v2) begins with tool design. It asks that MCP tools enable complete workflows rather than being just API endpoint wrappers. Tool names should be snake_case and carry a service prefix, as in the guide's own `example_greet` and `example_search_users`. Every tool should also have a `title`, a `description` that says when to use it, and correct `annotations`; the guide's `example_greet` tool, for instance, sets `annotations: { readOnlyHint: true }`.